The owner of a yoga studio runs her bookings, invoices and social posts through GoHighLevel. She has found a plugin for Claude with "contact" in its name and assumes it handles only her address book, which would leave most of her weekly work untouched.

According to MakeBox AI's marketplace listing, Contact Manager for GoHighLevel reaches further than its name suggests. The listing says the plugin gives access to all MakeBox tools for GoHighLevel, "not only contacts". MakeBox AI puts the total at more than 700 actions, covering conversations, calendars, deals, workflows, invoices, emails, social posts, AI agents and more. Calendars, invoices and social posts are all named in that list, so her three regular tasks fall within the areas that MakeBox AI says its tools cover.